The field `evaluated_permission` on an `agent.custom_tool_use` event in Claude Managed Agents tells the client how to treat a call to a custom tool, meaning a tool that runs in the developer's own code. With `"allow"`, the client runs the tool and sends a `user.custom_tool_result`. With `"ask"`, it sends a `user.tool_confirmation` and runs the tool only if the call was approved. On deny it sends nothing, since the server answers that call itself. In TypeScript, permission policies on custom tools first appeared in `@anthropic-ai/sdk` 1.19.0.

```typescript
case "agent.custom_tool_use":
  switch (event.evaluated_permission) {
    case "allow":
      // run the tool, send user.custom_tool_result
      break;
    case "ask":
      // send user.tool_confirmation, run only if approved
      break;
  }
  // On deny, do nothing: the server answers the call itself.
  break;
```